Every Friday, Marisol, a program manager, owes her leadership a summary of the team's AI coding assistant usage. She is unsure what such a summary should contain and in what order.

One worked layout is the sample Claude Code Productivity Report in Anthropic's `claude-code-monitoring-guide` repository. It covers a single week, June 1, 2025 to June 7, 2025, and runs in this order: an executive summary, usage metrics, Linear integration metrics, cost analysis, actionable insights, recommendations, and a session duration distribution. The report is a Markdown file, `sample-report-output.md`, and its charts are written as Mermaid code blocks, including pie charts for tool usage and token usage and a gantt chart for session length. Marisol can borrow the structure, but the numbers inside it are sample data and say nothing about her own team.